**Q: I took notes all through Claude Academy's AI Fluency for Creative Work course, but I've lost the thread. In what order do the steps of the analysis go?**

The flow has three stages. You begin by articulating your practice. Next, you analyze your work using the course's lenses. Last, you apply Delegation and Diligence. The flow is not meant to produce one verdict for everything you make, because it lands at different outcomes for different pieces of work. The 12-minute video in the lesson "Putting It All Together" shows the whole sequence from beginning to end.